**Decision guide: does Claude Startups fit your company?**

Claude Startups is Anthropic's program for founders building companies on Claude. These questions follow the terms Anthropic announced when it expanded the program on October 6, 2026.

**1. Is the program taking applications?** Check this first. An update dated October 13, 2026 said the current cohort was full and that Anthropic was not accepting new applications at that time. The Claude Startups page carries more details and answers to common questions.

**2. Does your company meet the eligibility rule?** There are two routes, and the rule joins them with "or." A startup may apply if it was founded in the last five years or if it was funded in the last two. A company founded seven years ago but funded last year meets the second condition.

**3. Is your company new to Claude Team?** The free year of the Claude Team plan, which covers up to five Premium seats, is offered to companies that are new to Team.

**4. Which benefits would you use?** Besides the year of Claude Team, Anthropic lists API credits, office hours with its Applied AI team, and special offers on tools that help with running an AI-native company.

**5. How much weight do you put on community?** Members get access to events such as Founder House, hackathons and meetups, although Anthropic notes that space is limited. They also get access to Anthropic's Startup Newsletter, which includes product and ecosystem news and offers a chance to be featured.